A school district asked Lena, an instructional coach, to prepare teachers to use AI well. Her friend Arturo lectures at a college and wants to teach the same subject to his own classes. Both have been assembling slides from scratch.

Claude Academy has two courses for people in their position, listed under "Teach and facilitate" in the AI Fluency collection. "AI Fluency for pK-12 Train the Trainer" has 4 lessons, and its pK-12 train-the-trainer focus matches Lena's assignment of training school staff. "Teaching AI Fluency" has 7 lessons and 1 quiz, and it is the one for Arturo to look at first. Both are reachable from https://academy.claude.com/collections/ai-fluency, where the same group also lists three short tutorials of 6 to 10 minutes each.